Kwame's infrastructure tool is a single Go binary. He has a Claude Code plugin for it in `claude-plugins-official`, and so far the only mention of it sits at the bottom of the README.

He can have the binary recommend the plugin itself by writing a `<claude-code-hint />` tag to stderr, a line that Claude Code converts into a one-time install prompt for the user. In Go, he tests the `CLAUDECODE` environment variable and prints the tag as a raw string:

```go
if os.Getenv("CLAUDECODE") != "" {
    fmt.Fprintln(os.Stderr,
        `<claude-code-hint v="1" type="plugin" value="example-cli@claude-plugins-official" />`)
}
```

`example-cli` is a placeholder for his plugin's name in the official marketplace. Every Claude Code version sets `CLAUDECODE`, and IDE extensions set it in their integrated terminals as well, so the line also appears when someone runs the binary there directly.